**Q: I assume the biggest command outputs are the worst thing for my Claude Code context. Right?**

Lydia Hallie's August 14, 2026 article on Claude Code sessions says really big outputs are actually fine. After 30,000 characters, Claude Code writes the output to a file and puts only a short preview and the path in the conversation. You can change that limit with `BASH_MAX_OUTPUT_LENGTH`. The trouble lies with output below the limit, which is appended to the conversation in full. A test runner that prints 400 passing tests one line at a time comes in under 30,000 characters, and those 400 lines then become part of every remaining turn in the session.